Tomás built a homework-checking agent for a tutoring company. Its arithmetic functions run in a separate program that the agent starts, and he is tired of shipping two processes for an `add` and a `subtract`.

In the Claude Agent SDK for Python he can move them into an in-process SDK MCP server, which runs inside his application. His old configuration points at an external stdio MCP server:

```python
options = ClaudeAgentOptions(
    mcp_servers={
        "calculator": {
            "type": "stdio",
            "command": "python",
            "args": ["-m", "calculator_server"]
        }
    }
)
```

The migration has three steps. He imports his tool functions, builds a server from them with `create_sdk_mcp_server`, and passes that server object where the stdio dict used to be:

```python
from claude_agent_sdk import create_sdk_mcp_server, ClaudeAgentOptions
from my_tools import add, subtract  # Your tool functions

calculator = create_sdk_mcp_server(
    name="calculator",
    tools=[add, subtract]
)

options = ClaudeAgentOptions(
    mcp_servers={"calculator": calculator}
)
```

The key `"calculator"` stays the same, and only its value changes.